A branch named `swap-client` is already open at a bus-timetable assistant, but the developer has prepared nothing outside the code. The assistant is moving from Claude Models on Google Cloud (Google managed) to Claude Models on Google Cloud (Anthropic managed), where Anthropic runs the Claude API behind the team's Google Cloud project.

Three steps come before the client code changes:

1. **Account:** complete every account setup step for the Anthropic managed offering.
2. **Access:** grant the IAM role `roles/claude.user` to each identity that makes calls, and set the project and workspace ID as environment variables.
3. **SDK:** install the package that provides the new client.

One review also belongs early in the plan. If a workload relies on a zero data retention (ZDR) arrangement, read the Anthropic managed offering's data retention terms before moving it.